The nightly job that writes weather summaries for a sailing app has its Amazon Bedrock token pasted into the code, so each replacement token means a new commit. The developer would like to supply it from outside the program.

For Claude on Amazon Bedrock, a bearer token (used instead of AWS credentials) can be delivered in two ways. The first fits here: put it in the `AWS_BEARER_TOKEN_BEDROCK` environment variable, which the Anthropic SDK reads when it resolves credentials from the environment.

```bash
export AWS_BEARER_TOKEN_BEDROCK="your-bearer-token"
```

The Python client then needs no token argument:

```python
from anthropic import AnthropicBedrock

client = AnthropicBedrock(aws_region="us-west-2")
```

The second way hands the token directly to the SDK client, which is handy when the program obtains it at run time. In Python that is `AnthropicBedrock(api_key="your-bearer-token", aws_region="us-west-2")`.